**I'd like my Claude Managed Agents agent to use GitHub's MCP server. What does the PHP look like? Is listing the URL all there is?**

The setup has two parts in `$client->beta->agents->create(...)`: declare the server in `mcpServers`, and add an MCP toolset to `tools`.

```php
use Anthropic\Beta\Agents\BetaManagedAgentsMCPToolsetParams;
use Anthropic\Beta\Agents\BetaManagedAgentsURLMCPServerParams;

$agent = $client->beta->agents->create(
    name: 'GitHub Assistant',
    model: 'claude-opus-5-6',
    mcpServers: [
        BetaManagedAgentsURLMCPServerParams::with(
            name: 'github',
            url: 'https://api.githubcopilot.com/mcp/',
        ),
    ],
    tools: [
        BetaManagedAgentsMCPToolsetParams::with(mcpServerName: 'github'),
    ],
);
```

The toolset's `mcpServerName` matches the `name` of the declared server, `'github'` in both places. Both classes come from the `Anthropic\Beta\Agents` namespace, and this form of `::with()` needs Claude PHP SDK 1.0.0 or later. Authentication stays out of this call, since credentials go in a vault that the session attaches.